**Q: What does `/btw` do in a local Code session in Claude Desktop these days? Also, I keep looking above the message box for permission prompts and they aren't there.**

Both changed in Claude Desktop v2.42304.0 (2026-10-15). In local Code sessions, `/btw` was changed to open a side chat in a pane beside the session, and each side chat gets its own tab. Permission requests and questions moved from above the message box into the conversation, so look for them among the messages.

Neither change was in third-party deployments at that release. Those deployments received `/btw` side chats in a pane and in-conversation permission requests and questions with v3.1623.0 (2026-10-20).